Running Claude Code inside GNU screen, or attaching to a background session, means a mod's pictures don't draw, no matter which terminal is in use. A user who attaches to a background session from Ghostty, for example, reads dimmed text where the picture would be. That text is the `alt` value that the mod's author gave the `Image` element, the mod interface element for PNGs and raw pixels.